A logistics company sells a shipment-tagging service that runs on whichever cloud each customer prefers. The developer hard-coded one model name for Claude Haiku 5.5 while prototyping on the Claude API, and a new customer wants to run on Amazon Bedrock.

The model ID depends on the platform, so it belongs in a lookup. Most platforms share `claude-haiku-5-5`, while the two Bedrock options add prefixes:

```python
MODEL_IDS = {
    "Claude API": "claude-haiku-5-5",
    "Microsoft Foundry": "claude-haiku-5-5",
    "Claude Platform on AWS": "claude-haiku-5-5",
    "Google Cloud (Google managed)": "claude-haiku-5-5",
    "Google Cloud (Anthropic managed)": "claude-haiku-5-5",
    "Amazon Bedrock": "anthropic.claude-haiku-5-5",
    "Amazon Bedrock (bedrock-runtime)": "global.anthropic.claude-haiku-5-5",
}
```

The two Google entries in this Python dictionary are the variants of Claude Models on Google Cloud. Claude Platform on AWS uses the plain ID, even though Amazon Bedrock does not. The new customer needs `anthropic.claude-haiku-5-5`, or `global.anthropic.claude-haiku-5-5` on bedrock-runtime.